An insurance agent built a careful monthly routine for checking commissions, yet he keeps doing the job by hand because Claude never starts it when he mentions "the carrier file."

The skill authoring reference in Anthropic's Small Business plugin points to the skill's description. It is the only thing that decides whether a skill fires, so it matters more than anything in the body. It needs two halves: what the skill does, in concrete third-person terms, and when to trigger, in the phrases the owner actually uses. Generic phrasing leaves the skill unused. The reference contrasts two versions:

```
Bad:  Reconciles commission data.

Good: Matches the monthly carrier commission file against what's booked in
      the CRM, flags anything off by more than USD 5, and drafts a chase email
      per carrier. Use whenever the owner mentions commissions, the carrier
      file, reconciling what they're owed, or says the monthly statement
      came in.
```